A QA engineer writes a Python harness in which Claude tests a checkout page. Her loop already halts after a browser action fails, and now she needs the reply for each remaining action that she never ran. She is using the browser toolset class in Claude Platform's Python SDK (beta) without the tool runner, the SDK helper that otherwise runs the loop. For executed calls, `browser.tool_result(call)` builds the block. For a skipped call she writes it by hand, where `call` is the `tool_use` block from Claude's response:

```python
{
    "type": "tool_result",
    "tool_use_id": call.id,
    "toolset_name": call.toolset_name,
    "content": "Not executed: an earlier action in this turn failed.",
    "is_error": True,
}
```

`tool_use_id` ties the answer to the call, and `toolset_name` is copied from it. The `content` string is the exact text the browser use tool requires. She appends the block to the turn's results.